A data analyst is building a dashboard for her company's research and development group and needs one figure for how fast it delivers and one for whether quality is holding. Intercom's choice, reported in Anthropic's December 17, 2026 article "The path to an AI-native SDLC", gives her a model.

For speed, Intercom used averaged PRs (pull requests) merged for everyone in R&D. For quality, it used downtime from breaking code changes. The article calls these slightly different from the metrics of Anthropic's Claude Code team, whose target was for most PRs to merge with at most one person involved and no increase in reverts or incidents. Both follow the article's advice of one number for speed, which identifies the bottleneck, and one for quality, which ensures the speed doesn't come at the cost of the final output's integrity.